**Memo to the cost-reduction team: your cache findings are also thinking findings**

Our coding assistant calls the Claude API with Sonnet 5.5, which has preserved thinking. Each of its `thinking` blocks stays valid only while the content sent before it stays as it was. Last sprint you ran the `cost-optimize` subcommand of `/claude-api`, and its audit for mid-task cache-breakers looks for prefix edits, that is, changes to content already sent. A prefix edit found there is the same finding as a preserved-thinking break, so please share your list.

We suspect these behaviors in our harness, each of which invalidates thinking:

- The system prompt is re-rendered between requests, so it stops matching what earlier blocks recorded in their `signature`.
- The tool list grows whenever a plugin connects, which causes the same mismatch.
- A reminder is injected for one turn and stripped on the next, which edits history indirectly.
- The transcript is converted into our own message types and back, and the round trip is lossy.

The overlap between our projects is large because most edits that invalidate thinking also restart the prompt cache. Services of ours that are already append-only for caching have nothing extra to pay for preserved thinking.

Neither team is blocked on the other. `cost-optimize` is a sibling of `preserved-thinking-migration` and need not be run first. As we fix thinking breaks, expect the effect to appear in your cache-hit numbers in most cases.